**Q: Since updating Claude Code, shift+enter in the agent view's dispatch input just adds a blank line. Bug?**

No, it was an intentional change. Claude Code 2.1.248 (August 27, 2026) changed shift+enter in the agent view dispatch input so that it inserts a newline. This made the key behave the same way it does in the regular prompt.

The same release assigned dispatching and attaching to ctrl+enter. After that change, the two combinations in the dispatch input worked as follows:

- **shift+enter** inserted a newline, so you could write text across several lines.
- **ctrl+enter** dispatched and attached.

When you want to dispatch what you typed and attach in one step, press ctrl+enter.